Everyone at a small public-library vendor logs in to one shared host, and its login profile sets a test endpoint address and a token for experiments. A developer is about to restart the book-recommendation agents from there and assumes those settings affect only his own scripts.

They reach further than that. With self-hosted Claude Managed Agents on Docker Compose, a value of `ANTHROPIC_BASE_URL`, `ANTHROPIC_API_KEY` or `ANTHROPIC_AUTH_TOKEN` in the terminal that runs Compose commands gets passed by Compose to the server. The server then uses it for model calls.

Clearing all three in that terminal, before any Compose command of the rollback, prevents it:

```bash
unset ANTHROPIC_BASE_URL ANTHROPIC_API_KEY ANTHROPIC_AUTH_TOKEN
```